**We're comparing clouds for Claude. Is the 10% extra for US-only inference an Anthropic-wide rule, including Bedrock?**

Not on every platform. The 1.1x multiplier for US-only inference, set with the `inference_geo` parameter on Claude 4.6 and later models, applies on these three:

- the first-party Claude API
- Claude Platform on AWS
- Claude Models on Google Cloud (Anthropic managed)

It also applies in Claude in Microsoft Foundry to deployments of the US Data Zone Standard type.

Amazon Bedrock and Claude Models on Google Cloud (Google managed) are partner-operated, and they have independent regional pricing instead. Use their own price lists for those estimates. Watch the names when comparing: Claude Platform on AWS and Amazon Bedrock fall on opposite sides, as do the two Google Cloud offerings.